**Who sees a `ToolsetUsageError`**

`ToolsetUsageError` goes to your code, never to Claude. In the beta toolsets of the Python and TypeScript SDKs, it stops the run and Claude reads nothing. The tool runner doesn't catch it, and neither does `tool_result` (TypeScript: `toolResult`), so it propagates to whoever called them. The SDK raises it for a configuration error, a misuse of the SDK during a call, a call after `close`, or an exception from the driver's state report method, `_browser_state` (TypeScript: `browserState`).